Accuracy, cultural fluency in both English and Spanish, and a voice resembling the organization's own organizers were the criteria, in addition to privacy, on which candidate model providers were continuously assessed. To manage cost and stay model-agnostic, the resulting system lets a question's complexity determine whether Claude Opus, Sonnet or Haiku is used, for queries as well as evaluations and monitoring. Anthropic's case study reports this design for Ask Aya, built by the National Domestic Workers Alliance.